**What is `--web` actually running on my machine?**

*The URL it printed points at 127.0.0.1, which surprised me. Does my API credential get handed to that page?*

No, credentials never leave the CLI. With `--web`, `ant beta:sessions connect` (`ant` 1.32.0 or later) starts a local server on `127.0.0.1` that serves the Claude Console's session viewer for your Managed Agents session. The page sends requests only to the local `ant` process, and that process makes the API requests. The server accepts no connections from other machines and runs until you press Ctrl+C.

To get the URL printed without a browser opening, add `--no-browser`:

```bash
ant beta:sessions connect sesn_011CZkZAtmR3yMPDzynEDxu7 --web --no-browser
```